A game studio's infrastructure lead, Mei, tracks her Anthropic organization's federation entries in a spreadsheet that has drifted out of date. She wants a Go program that shows what really exists and retires one obsolete entry.

In the Anthropic Go SDK, `client.Organization.Federation.Rules.List` fetches the federation rules from GET /v1/organizations/federation_rules. Its query argument is an `anthropic.OrganizationFederationRuleListParams`, and the result is a `*pagination.PageCursor[anthropic.FederationRule]`, a page of rules. To retire the obsolete rule, she calls `client.Organization.Federation.Rules.Archive` with its ID. Archiving is a POST to /v1/organizations/federation_rules/{federation_rule_id}/archive rather than a DELETE, and it returns a `*anthropic.FederationRule`.

```go
page, err := client.Organization.Federation.Rules.List(ctx, anthropic.OrganizationFederationRuleListParams{})
if err != nil {
	return err
}
// page is *pagination.PageCursor[anthropic.FederationRule]
archived, err := client.Organization.Federation.Rules.Archive(ctx, federationRuleID)
```